The prefix check, which a thinking block fails when the content before it changes, still matters during a Claude model switch. Leave the system prompt, the tools and the earlier messages as they were, because a model with preserved thinking can return a 400 error for a Claude API request that fails the check. One exception exists: a destination model that doesn't accept system messages. Any switch can land on such a model.